**Network keys that `--control-fd` changes live**

`--control-fd`, the Anthropic Sandbox Runtime (`srt`) option that reads config lines from a descriptor while the command runs, can change the network lists on every platform. Once a line is accepted, `network.allowedDomains`, `deniedDomains` (with `deniedDomainReasons`) and `deniedResolvedAddresses` take effect on the next connection. The proxy consults them per request, and the resolved-address check is rebuilt from the same line. `network.mitmProxy` and `network.tlsTerminate.excludeDomains` change the same way, because the proxy reads them per request too.